# Message size limits in the Python Agent SDK

The Python Agent SDK runs the Claude Code CLI as a subprocess and receives messages from it. The `max_buffer_size` option in `ClaudeAgentOptions` caps the length of any one of those messages, and its default is 1,048,576 characters. A longer message makes the SDK raise `CLIJSONDecodeError`:

```text
Failed to decode JSON: JSON message exceeded maximum buffer size of 1048576 bytes...
```

The wording says bytes, but the limit counts characters.

## Why small files can exceed the limit

A file does not need to be 1 MB to produce a message this long.

- **PDFs.** When Claude reads an entire PDF with the Read tool, the tool result contains the file's base64 encoding twice. A PDF of about 393 KB or more can therefore reach the default limit.
- **Screenshots.** A tool result that carries a screenshot also contains the base64 twice. This is true whether the screenshot comes from Read or from an MCP tool.
- **Text files.** Edit and Write messages can reach the limit on a file well under 1 MB. Whether they do depends on how much of the file changes.

## Choosing a larger value

Raising the option stops the error:

```python
options = ClaudeAgentOptions(max_buffer_size=64 * 1024 * 1024)
```

This setting covers a screenshot, and it covers a Read of a whole PDF up to the Read tool's own 20 MB limit. It is not a guarantee for every tool call. An Edit of a very large file, for example, can bring the error back, and the remedy then is a still higher value.